**Choosing a label for an idle run in your UI**

An operator console wants to show "out of budget" or "interrupted" beside an idle dynamic workflow run in Claude Managed Agents (beta), yet the `workflow_run.status_idle` event names no cause. Start with the session's `stop_reason`: `budget_reached` points to the budget. When the session shows `requires_action` in its place, use other evidence. Either compare the session's `usage.list_cost` with its budget, or see whether one of its threads sent a `session.thread_status_idle` whose `stop_reason` is `budget_reached`.